Elena, an engineering student, has read every lesson of "AI Fluency for students" on Claude Academy, but her account shows nothing that marks the course as done. She has started keeping screenshots of finished lesson pages as her own record, and she suspects that something is broken.

One step is still open. The completion badge for this course arrives once the learner passes the final quiz. Elena's route is to take that quiz, which has 8 questions, and reach a score of 80% or higher. When she passes, the completion badge for "AI Fluency for students" is added to her account. From there she can look at the badge and share a verifiable link to it, which makes a better record than her folder of screenshots.